# Migration checklist: tooling built around Claude Code, updating to 2.1.327

Teams that maintain gateways, onboarding guides, VS Code instructions or plugin tests can work through these items for Claude Code 2.1.327, dated November 17, 2026.

- [ ] **Expect a new header at the gateway.** The gateway hint headers gained `x-claude-code-managed-settings-checksum`. It goes out wherever managed settings set `CLAUDE_CODE_GATEWAY_HINT_HEADERS=1`. If your managed settings had that value before the update, the header is sent for you too.

- [ ] **Update the renderer name in guides.** The non-fullscreen renderer received the name `classic`. Both of these commands work, so existing instructions are not broken:

```
/tui classic
/tui default
```

- [ ] **Drop references to removed IDE tools.** The VS Code IDE connection lost tools that were unused, namely openFile, saveDocument, getOpenEditors and related ones.

- [ ] **Teach the new Explorer entry.** In VS Code, the Explorer's right-click menu gained "Claude Code: Add to Chat". Choosing it @-mentions the selected files and folders in the chat.

- [ ] **Rerun plugin evaluations.** `claude plugin eval` was changed in two ways for plugins that have a permission hook. Its deny rules stay in force over the hook, and calls that the hook let through are flagged. A test that counted on the hook overriding one of those deny rules needs a new expectation.

To confirm which version a machine has before starting, run `claude --version`.